HubSpot features in a customer quote in Anthropic's article "More ways to work with Claude: Sheets, Whiteboards, and Interactive Connectors." The customer said live dashboards in Claude pull from HubSpot to show its CSMs what matters for each call and which customers to reach out to next. It also said follow-up emails are drafted within 30 minutes of a call ending.